The hiring-screener skill in Anthropic's small-business plugin tells Claude not to score, rank, comment on or be influenced by several personal signals. A candidate's name is out as a proxy for ethnicity, gender and national origin. Age, graduation years and "digital native" reads are out as direct age discrimination. Gender, pronouns and photo are protected and irrelevant to the work. Address, neighborhood and commute guesses are a proxy for race and class, and the candidate is left to judge their own commute.